To keep costs low, the author of a bird-sighting log app pairs its small model with another copy of itself to check plans on multistep jobs. Both run Claude Haiku 4.5 (`claude-haiku-4-5-20251001`), wired together by hand.

The advisor tool on the Claude API (beta, header `advisor-tool-2026-03-01`) replaces that wiring: an executor model does the work and consults an advisor model mid-generation. The same-model pairing won't carry over, though. In general, the advisor must be at least as capable as both the executor and Claude Sonnet 4.6, so there are two bars to clear. Haiku 4.5 is not accepted as its own advisor, while `claude-sonnet-4-6` and `claude-haiku-5-5` are.

That rule is only a general guide. Each executor model has its own exact set of accepted advisors, and a Messages API request with an invalid pair returns a `400 invalid_request_error` naming the pair.